Anthropic's financial services plugins are a set of open-source plugins that give Claude specialized capabilities for finance work. They cover financial modeling, equity research, investment banking, private equity, and fund administration. Anthropic publishes them in a public GitHub repository, and you make them available by adding that repository to Claude as a plugin marketplace. Once the marketplace is in place, you can add its individual plugins.